A woman who runs a secondhand shop wants to see what a month's marketing plan built from her own sales would look like before she tries it. Anthropic's Small Business plugin, in the GitHub repository anthropics/knowledge-work-plugins, has a worked example of this. The plugin bundles 44 skills for Claude, and its content-strategy skill includes a reference file at `small-business/skills/content-strategy/reference/examples/retail-boutique-example.md`.

In it, a sample vintage clothing boutique asks "What should I push this month?" The skill answers with a content brief, a short plan of what to promote and how, built from the shop's sales history. She can read the sample to see the shape of the result, then install the plugin in Claude Code:

```bash
claude plugin marketplace add anthropics/knowledge-work-plugins
claude plugin install small-business@knowledge-work-plugins
```